Sam runs a Python help desk bot that sends the same long product manual to Claude with every question. Questions arrive in bursts with quiet gaps between them, and he is tired of marking by hand which parts of each request should be reused.

Two cache control additions to the Anthropic Python SDK address this. Version 0.64.0, released on 2025-08-13, made the 1 hour TTL cache control generally available; TTL means time to live, the period a cached entry lasts. Version 0.83.0, released on 2026-02-19, added top-level cache control, also called automatic caching. Sam needs at least 0.64.0 for the generally available one-hour lifetime and at least 0.83.0 for automatic caching, so 0.83.0 is the lowest version that follows both additions.